A chat window that sits still while Claude reasons can be the result of a model upgrade. Take an app whose only sign of activity is the summary of Claude's reasoning, shown live. After a switch to Claude Sonnet 5.6 or Claude Opus 5.6, that text shows up when the reasoning is over. Anthropic stated on December 21, 2026, that thinking summaries arrive after the reasoning ends on these two models, and it told developers who display them live to add some other indicator of progress.